**Q: How do I track a plugin from creation to deletion in the Compliance API?**

Four activity types in GET `/v1/compliance/activities` cover the plugin lifecycle:

- `claude_plugin_created` records that a plugin was created.
- `claude_plugin_updated` records that it was updated.
- `claude_plugin_replaced` records that it was replaced.
- `claude_plugin_deleted` records that it was deleted.

Updating and replacing are separate types, so include both when you build a history. Each of the four carries `plugin_id` and `plugin_name` to identify the plugin. Both fields are optional and nullable, which means either one can be absent or null. Check for that before grouping activities by plugin, or your code may fail on a record with no identifier.